Every month, Rosalind, the finance lead at an engineering consultancy, emails team leads to ask which contract their Claude usage belongs to. She then copies the replies into a spreadsheet next to each contract's work breakdown structure (WBS) code.

Project tags, available in beta on Claude Enterprise plans, fit this job. They let an organization label its Claude projects with codes it already uses, such as a WBS code, a charge code or a client-matter number. Most spend in those projects can then be seen by tag, either in organization settings or through the API.

One boundary matters for Rosalind's plan: project tags only work inside projects. Work done outside a project doesn't get a tag, so her teams need to do contract work inside the matching project for it to appear under the right code.